Diego clones his new employer's repository, which ships a settings file that pre-approves certain actions and lists extra folders. Claude Code applies none of that and prints a warning containing `this workspace has not been trusted`.

The warning means that Claude Code found `permissions.allow` rules or `permissions.additionalDirectories` entries in the project's `.claude/settings.json` or `.claude/settings.local.json` and left them unapplied. Allow rules from project settings require workspace trust, which a user grants by accepting Claude Code's trust dialog. The message begins like this, although the count, the setting name and the file depend on the configuration:

```text
Ignoring 2 permissions.allow entries from .claude/settings.local.json: this workspace has not been trusted.
```

The project's `deny` and `ask` rules aren't affected. Diego runs `claude` interactively in the directory once and accepts the dialog.